`That doesn't look like the full code` is a Claude Code login message that asks for a more complete paste: copy the whole login code from the browser, including the `#` in the middle, and paste it again. A related message, `OAuth error: Invalid code. Please make sure the full code was copied`, means the login code expired or was truncated during copy-paste. For that one, press Enter to retry and complete the login quickly after the browser opens.